A running-club coaching agent writes down each member's pace goals so that it can use them in later sessions. The last session has just gone quiet, and the developer is ready to shut the containers down and return to the earlier version.

A short pause comes first. In a Docker Compose rollback of self-hosted Claude Managed Agents, idle sandboxes need time to save their memory store files, where notes such as these are kept.

Look up `CMA_SANDBOX_MAX_IDLE` in the new release's `.env`, and wait 1 minute longer than that value. With default settings, the wait is 2 minutes. After it ends, stop the new stack from the new Compose directory:

```bash
docker compose stop sandbox
docker compose down
```